Five kinds of ad draft appear together in one Claude marketplace listing: YouTube Ads, LinkedIn Ads, TikTok Ads, responsive search ads for Google Ads, and Meta Ads. The Meta drafts are meant for Facebook and Instagram. The listing that claims this coverage belongs to the plugin Ads Creation & Copy - Automations.app.